When an organization reaches Google Cloud Vertex AI through a gateway or proxy of its own, the Claude add-ins for Microsoft Office can send their Vertex AI direct traffic the same way. The admin needs the gateway's HTTPS base URL, and that URL has to contain the API version, as the `v1` in `https://ai-gateway.example.com/vertex/v1` does. If Claude Code has been set up for that gateway, the value of `ANTHROPIC_VERTEX_BASE_URL` is the one to reuse. The add-in manifest accepts it under the name `gcp_base_url`.